A website restricts which pages can frame it with a directive in its response header. For an MCP App in Claude to embed the site in an `<iframe>`, that list needs both `https://claude.ai` and the connector's sandbox host, the `claudemcpcontent.com` host that serves the app's views. If either is missing, the site doesn't load. It also fails when the view lacks a fixed sandbox host. In both situations, the developer console on the Claude page shows a Content Security Policy error that names `frame-ancestors`.